An engineer at a travel company has six AI agents behind a dispatcher and wants to combine them later. She worries that the rules buried in their instructions will get lost along the way.

Anthropic's single-agent-loop-kit, a reference implementation on GitHub, addresses this in Step 0 (Audit) of its skill. While listing the agents, Claude is told to read every agent's prompt, including the prompt of the router, the component that sits in front of the subagents. It notes what the later fold step will need. Folding means turning a subagent into a skill, tools, or both, inside the main agent.

These observations go in the "Prompt notes" section of the plan, `single-loop/PLAN.md`. The router's prompt matters because it is usually the longest in the system and holds the rules every team added. Nothing changes in the code during this step.